On a whiteboard, the team behind a film-festival scheduling agent is drawing arrows out of Claude Sonnet 5.6 and Claude Opus 5.6, marking which handoffs carry Claude's earlier reasoning along.

Only one arrow earns the mark. Under preserved thinking on the Claude API, a `thinking` block records the model that produced it, and another model uses it only if it reads that producer's blocks. Claude Opus 5.6 reads Claude Sonnet 5.6's blocks, and that is the sole exit from Claude Sonnet 5.6 that keeps the reasoning. Claude Opus 5.6's own blocks are read by no other model, Claude Sonnet 5.6 included.

Every other arrow is a downgrade: the unreadable blocks are left out of that call and the request still succeeds. Schedules that depend on Claude Opus 5.6's reasoning should stay on that model. These rules have not yet been observed directly.